# What makes a Claude Code plugin a mod

A mod is a Claude Code plugin that carries an entry file of code. That file is called the hooks module. It is written in JavaScript or TypeScript, and Claude Code calls its functions when events happen. You can get a mod in two ways: ask Claude to write one during a Claude Code session, or write the files by hand. Both routes need Claude Code v2.1.287 or later, and `claude --version` in your shell prints the version you have.

The feature that separates a mod from any other plugin is a single key. On loading a plugin, Claude Code reads its `hooks/hooks.json`, and a `modules` key in that file turns the plugin into a mod. The key lists one path, written relative to `hooks.json` itself:

```json
{
  "description": "The first-mod hooks module",
  "modules": ["./register.js"]
}
```

The file at that path exports a function named `register`. Claude Code calls `register` when the mod loads and hands it another function, `on`. Every call to `on` names an event and attaches an event handler to it, and such a handler is called a hook. This module registers one hook, which counts tool calls and then lets each tool run as usual:

```javascript
let calls = 0

export function register(on) {
  on('tool.call', async ($, e, next) => {
    calls += 1
    return next(e)
  })
}
```

Nothing has to be compiled between saving this file and loading it. Claude Code loads `.js` and `.ts` files directly, so a mod author can work without Node.js, a bundler or a build step.